Priya builds mobile games and subscribes to Claude Max. She noticed that her plan includes a monthly allowance for the API, so when Claude Code told her she had reached her limit, she assumed that allowance would cover the extra work.

It won't. The monthly API credits included with the Max and Ultra plans are separate from usage credits, which are the pay-as-you-go balance that lets someone on Pro, Max, or Ultra continue after hitting included plan limits. Monthly API credits don't apply to usage credits in Claude, Claude Code, or Claude Cowork. To keep coding past her Max limits, Priya needs to go to Settings > Usage, turn on the toggle in the Usage credits section, and buy usage credits. That extra usage is billed at standard API rates.